The Lens Studio extension for Claude has a short setup routine, described in its Claude marketplace listing. Lens Studio must be open. On first use of the extension, an authentication permission prompt appears and the user accepts it. That acceptance is a one-time step, since subsequent sessions do not require it again.